**One task per conversation in Claude Code**

"One task per conversation" is a recommended Claude Code habit: each piece of work gets its own conversation, with the `/clear` command run in between. The reason is that long sessions accumulate noise. Moving from "fix the login bug" to "refactor the billing module" is the kind of switch that calls for it:

```
/clear
```

After the command, the next task starts fresh, while the project's `CLAUDE.md` file, which holds durable context, carries forward.